The form card and the link card are two additions to Claude Code cloud sessions for handling requests from MCP servers. The form card, added in 2.1.316, lets the user fill in or decline a form that an MCP server asks for; such requests used to be canceled without the user seeing them. The link card, added in 2.1.317, lets the user open or decline a link an MCP server asks them to visit, a request that previously went unseen.